Two engineers at a startup are arguing over their Model Context Protocol (MCP) design. One insists that the agent's reasoning loop must live on the server, and the other says it belongs in the host application. Each hopes that the MCP community's agent group has already ruled in their favor.

It has not. The charter of the MCP Agents Interest Group does not predetermine where inference or agent loops run. It also leaves open whether a particular capability belongs in Tasks, in an Agents Extension, or in existing MCP primitives. The group evaluates those questions through its discussions. Neither engineer can cite the charter as support for a placement. If they want to hear or add to the reasoning, the group holds a weekly 30-minute Working Session, published at meet.modelcontextprotocol.io, and uses the Discord channel `#agents-wg`.